**The ±14 and ±10 reference points**

±14 and ±10 points are two worked noise figures for a binary pass-rate eval of a Claude-powered app, each the approximate half-width of a 95% confidence interval. The first belongs to 25 test cases run at 2 reps, a rep being one repeated run of a prompt. The second belongs to 50 test cases, also at 2 reps. Both follow from `1/sqrt(n·reps)`. Working out the same figure for a particular test set shows what that split is able to reveal and what it cannot.